**Q: I'm new to security. How does an attack on a company usually unfold, step by step?**

Anthropic's July 2026 article on the cybersecurity company Outtake describes three stages that attackers typically move through, and says AI has accelerated the process.

1. **Weaponize public data.** Before breaking into anything, attackers harvest publicly available information about an organization and its executives and employees.
2. **Build impersonations as lures.** They turn that intelligence into bait, such as a fake website with a fraudulent login page, to trick victims into handing over credentials.
3. **Exploit internal systems.** The access gained from the lures helps the attacker get inside the perimeter and reach the organization's most valuable and sensitive assets.

The article calls this three-part sequence predictable.